**Does piping into plain `claude` break interactive mode on a Mac or Linux box? A colleague on Windows says it always errors out.**

Your colleague is describing Windows behavior. On macOS and Linux, when you start `claude` without `-p` and stdin is piped or redirected, Claude Code reads your keystrokes from `/dev/tty` and starts the interactive session anyway. Any piped text becomes your first prompt.

The `Claude Code can't read the keyboard here` message shows up on those platforms only when `/dev/tty` can't be opened, and its first line then names `/dev/tty` in place of the Windows wording. If you see it, run `claude` directly in a terminal without piping or redirecting input, or add `-p` to get a non-interactive reply.